An access token from `gcloud auth application-default print-access-token`, not a Claude API key, authorizes a work item metadata update when the call goes through Google Cloud. The token is sent in a header to a URL that includes the project and workspace IDs:

```
Authorization: Bearer $(gcloud auth application-default print-access-token)

https://claude.googleapis.com/v1/projects/$ANTHROPIC_GOOGLE_CLOUD_PROJECT/locations/global/workspaces/$ANTHROPIC_GOOGLE_CLOUD_WORKSPACE_ID/invoke/v1/environments/$ENVIRONMENT_ID/work/$WORK_ID
```

That address and credential are the form that the beta Update Work Item endpoint takes on Claude Models on Google Cloud (Anthropic managed).